**Q: We have a lot of Slack channels. My understanding is that I can attach a Claude Tag Bundle once at the workspace level and not have to do each channel. Is that correct?**

Yes. Attach Bundle, in the beta Claude Tag API, accepts either a Slack channel or a Slack workspace as the place to attach a Bundle:

```
POST /v1/organizations/claude_tag/bundles/{bundle_id}/targets
```

When the Bundle is attached to a workspace, it can be used in that workspace and in every channel within it, so one attachment covers them all. Attaching to a specific channel remains an option through the same endpoint. In both cases the channel or workspace must already be set up, because attaching never sets a channel up.